An email reaches a consultant from a chain of pet-grooming salons: their reminder-message writer "runs on Claude Models on Google Cloud", and they want a quote for extending it. The attached log line shows a request to `aiplatform.googleapis.com`.

The phrase in the email settles nothing. Without "(Anthropic managed)" or "(Google managed)" after it, "Claude Models on Google Cloud" covers both offerings. The log line does settle it, because a host containing `aiplatform` is one of three signs of Claude on Vertex AI, the Google managed offering. The other two are an SDK client whose name contains `Vertex` (`vertex` in Go) and access granted through Google's own IAM roles for Vertex AI.

The Anthropic managed platform would show `claude.googleapis.com` and a client name containing `GoogleCloud`. Had there been no code, host or role to inspect, the consultant's next step would be to ask which offering the salons use.